Crunchbase MCP, the Crunchbase listing in the Claude marketplace that supplies private market data to AI tools and agents, exposes 16 tools, and every tool name begins with the prefix `cb_`. Six of the 16 share the longer prefix `cb_expert`:

```
cb_expert_build_search
cb_expert_query_answer
cb_expert_query_domain
cb_expert_resolve_entity
cb_expert_submit_feedback
cb_expert_submit_search_feedback
```